**User profiles survive an operator archive; stored credentials don't**

The existing user profile of each customer is reused when that customer links again after a Linked billing app's operator service account (the account that bills customers) is archived. What gets replaced is the connection ID and the OAuth tokens: the back end stores the new values in place of the earlier ones. Only a person with the Admin or Billing role at the customer can link again, so arrange a time with them before unlinking begins. Linked billing is a beta feature of Claude Platform OAuth.